**An MCP tool never ran on a request covered by Inference hooks, and there was no tool result at all. Where should I look?**

Check the stop reason first. When Inference hooks govern a Claude API request and a strict tool call (`strict: true`) doesn't match, the response can stop with `schema_enforcement_failed` instead of running server tools or MCP tools. A call doesn't match when it breaks its schema or names a client tool that isn't in the request.

If you find that stop reason, it accounts for the tool not running. Discard the response and don't execute any calls that it contains. If you stream these requests, also expect each strict call's input to arrive all at once when the call ends, which is how requests governed by Inference hooks deliver it.